A deployment pipeline for a stargazing-forecast app already has an identity token for its workload. The developer wants a smoke test that creates an agent session with a plain cURL request, and wonders how that token becomes something the Claude API accepts.

Workload Identity Federation covers this case for Claude Managed Agents (beta, with beta header `managed-agents-2026-04-01`). It lets a workload trade its identity token for an access token, in two steps:

1. Set up Workload Identity Federation with its default scope, `workspace:developer`.
2. Exchange the workload's identity token for an access token.

The access token goes in `ANTHROPIC_AUTH_TOKEN`, and the cURL call to the sessions API reads it from there. That variable takes precedence over federation settings, so it should be set only in the shell where the cURL request runs. The Claude API also accepts other credentials, such as an API key.